**I need to turn on a beta Claude API feature from Ruby. Is the beta name a string, a symbol, a hash? And which method takes it?**

Beta names go in the `betas:` argument as an array of strings, even when you have just one. In the Anthropic Ruby SDK, `betas:` is valid only on `client.beta` methods and not on the non-beta path, so a request that needs it goes through something like `client.beta.messages.create` instead of `client.messages.create`. Here it enables the task budgets beta:

```ruby
response = client.beta.messages.create(
  model: :"claude-opus-5-6",
  max_tokens: 16000,
  output_config: { task_budget: { type: :tokens, total: 64_000 } },
  tools: tools,
  messages: messages,
  betas: ["task-budgets-2026-03-13"]
)
```

An existing call has to move to the `client.beta` path when you add `betas:`.